**Cache-breaker: dynamic content above a breakpoint**

Dynamic content above a breakpoint is a common cache-breaker on the Claude API. A breakpoint is the `cache_control` marker that closes the cached prefix, and any byte change before it triggers a new cache write. Timestamps count as such a change, and so does a new set of tools. The remedy has two parts: put dynamic content in the newest user turn, and leave earlier turns exactly as they were sent.